# Tracking which reasoning survived a one-time change

After a single change by your code, two earlier thinking blocks fail preserved thinking's prefix check and the Claude API returns a 400. You add `prefix_mismatch_behavior: "drop_block"` under `thinking.block_binding`, plus the beta header `thinking-binding-controls-2026-08-01`. The next request goes through without blocks 1 and 2, and Claude writes block 3. The request after that loses 1 and 2 once more, keeps 3 and adds 4. To see exactly which blocks were dropped, read the `input_transformations` array.